A legacy ticketing system with AI bolted on is what one helpdesk vendor in the Claude marketplace sets itself against. Its alternative is to supply a team of AI agents plus the helpdesk in which those agents work, and it calls this a new way to run support. The vendor is Richpanel, whose Richpanel AI listing also makes the claim that it ranks among the fastest-growing choices for AI customer support.